**`media_download_failed` (Claude Messages API)**

`media_download_failed` is an HTTP 400 error code in the Claude Messages API. It means that one or more images or documents in the request could not be downloaded from their URLs, and that trying again is not expected to help. For each block listed in `paths`, the caller has three options: fix its URL, send its content another way, or remove it. The request is retried only after one of those changes. Its `details` are typed as `MediaDownloadFailedErrorDetails`.

```
error_code: "media_download_failed"
```